The SSE (server-sent events) stream of a Claude Managed Agents session (beta) is not guaranteed to last for a whole turn in the C# SDK. It may finish early or throw, and a stall produces `TaskCanceledException`. A quiet early end can be detected with a flag, `done`, that the loop sets on a terminated event or on an idle event whose stop reason is not `requires_action`:

```csharp
if (!done) throw new IOException("The stream ended before the turn did; reconnect.");
```

In every one of these cases the client reconnects to the same session. It must not send the user message a second time.